An on-call engineer named Aiko is chasing a startup failure in a TypeScript service that uses Anthropic's SDK with AWS. She suspects that the step that looks up AWS credentials is at fault, and she wants that step to use the same logger she configured on the client.

The relevant change came in version 0.6.0 of the AWS SDK package in Anthropic's TypeScript SDK repository (anthropic-sdk-typescript). Released on 2026-06-30, it added a feature listed under Bedrock that passed the client logger to the AWS credential provider chain, the mechanism that resolves AWS credentials.

Aiko should confirm which version the service has installed and, if it is 0.5.0 or older, upgrade to 0.6.0 or later before reproducing the failure.